**Stopping, restarting or adding runs to a recurring agent**

Recurring agent work sometimes has to stop for a while, start again, be retired, or run once more outside its timetable. Four controls cover those cases: pause, resume, archive, and an extra run triggered on demand. Pausing, resuming and archiving are available at any time. These controls belong to scheduled deployments, the cron-based feature of Claude Managed Agents that Anthropic put into public beta on June 9, 2026.